**Checklist: before you shrink what your Claude API application sends and receives**

Use this list for the first round of cost work, the round limited to "free wins". A free win is a lever that lowers what you pay without lowering output quality.

- [ ] **The change belongs to one of the five free wins.** They are prompt caching, input-token hygiene (which includes a prompt audit), loop hygiene, output-token hygiene and batch processing. All five are applied ahead of any lever that trades intelligence for savings. A change to budgets, effort, model choice or a multi-model architecture is a tradeoff and waits for a later round.

- [ ] **Prompt caching has no planned end date.** Caching goes in among the first levers and stays on permanently. Remove any ticket that schedules turning it off once spend has dropped.

- [ ] **Every history edit has been checked against Anthropic's Preserved thinking page.** This applies whenever client code trims or prunes earlier conversation turns to save tokens. That page governs which edits are valid. The client-side prune recipes in the cost guide and the cookbook do not account for preserved thinking, so copying one of them does not satisfy this item.

- [ ] **The expected saving was sized from current pages.** Fetch Anthropic's Pricing and Cost Optimization pages before writing down a number. Per-model figures live there and change with each model release. The price of a cache read, for instance, differs by model, so no single figure covers all of them.

- [ ] **Conflicts were settled in favor of the fetched page.** If a measured figure quoted in the claude-api skill's cost guidance differs from what the Pricing or Cost Optimization page shows, use the page.